# Briefing: Variables and Tokens in Plugin MCP Configuration

**Subject.** This briefing covers how paths and credentials reach Model Context Protocol (MCP) servers bundled with Claude Code plugins, as described by the mcp-integration skill in the plugin-dev toolkit.

**Substitution.** All MCP configurations support environment variable substitution, and the skill describes two kinds of variable. The first is `${CLAUDE_PLUGIN_ROOT}`, which resolves to the plugin directory. The skill's instruction is always to use it for portability:

```json
{
  "command": "${CLAUDE_PLUGIN_ROOT}/servers/my-server"
}
```

The second kind comes from the user's shell:

```json
{
  "env": {
    "API_KEY": "${MY_API_KEY}",
    "DATABASE_URL": "${DB_URL}"
  }
}
```

**Tokens for HTTP servers.** An HTTP server is a RESTful MCP server with token authentication. Beyond REST APIs and tokens, the skill lists custom API backends and stateless interactions as use cases. The token variable goes in `headers`, next to any custom header:

```json
{
  "api-service": {
    "type": "http",
    "url": "https://api.example.com/mcp",
    "headers": {
      "Authorization": "Bearer ${API_TOKEN}",
      "X-Custom-Header": "value"
    }
  }
}
```

**Tokens for WebSocket servers.** A WebSocket server offers real-time bidirectional communication, which the skill suggests for data streaming, persistent connections, server push notifications and low-latency requirements. Its example uses a `wss://` address and the same header pattern:

```json
{
  "realtime-service": {
    "type": "ws",
    "url": "wss://mcp.example.com/ws",
    "headers": {
      "Authorization": "Bearer ${TOKEN}"
    }
  }
}
```

**Action for authors.** The skill's best practice is to document every required environment variable in the plugin README. For the snippets above, the user-supplied variables are `MY_API_KEY`, `DB_URL`, `API_TOKEN` and `TOKEN`.